**`defer_loading: true` and the prefix check**

A tool with `defer_loading: true` isn't in Claude's context until something refers to it. That matters for the prefix check, which the Claude API runs on thinking blocks sent back to models with preserved thinking, such as Claude Opus 5.6. The check normally fails if `tools`, `system`, or an earlier message changed after a block was produced. A deferred tool that nothing has referred to doesn't count as such a change. The exemption carries that condition: it covers the tool while it remains unreferenced.